Sensitive values are why an imported vault credential needs editing before you apply it with the Anthropic Terraform provider. A URL counts as sensitive and is generated as `null`, while a secret can't be imported at all. Open the configuration that Terraform generated and add what is missing. The URLs belong in `mcp_server_url` and `token_endpoint`. The secrets belong in the write-only arguments, which you can spot by the `_wo` ending on their names.